# Questions admins ask about Microsoft 365 tool limits in Claude

These answers apply to Team and Enterprise plans, where an organization can set each Microsoft 365 connector tool to **Always allow**, **Always ask**, or **Blocked** for all members.

**We switched a tool to Always allow, and Claude stopped asking one member immediately. Why?**
That member probably chose **Always allow** for the tool at some earlier point. Once the organization also sets **Always allow**, Claude can stop asking them right away.

**Does Always allow remove every restriction?**
No. It lets members choose how Claude uses the tool, but only within your other settings and Anthropic's limits. It does mean that in **Auto** Claude can use the tool without asking.

**A scheduled task finished without using a Microsoft 365 tool. What happened?**
Check whether the tool is set to **Always ask**. Scheduled tasks in the cloud may wait for approval for such a tool or complete without it.

**How do we keep scheduled tasks from using a tool?**
Set the tool to **Blocked**. That setting isn't specific to scheduled tasks: Claude can't use a blocked tool through this connector for any member.

**Where did Needs approval go?**
It's now named **Always ask**. Claude asks at least the first time it uses the tool in a conversation, and members can't select **Always allow** for it.

**Can we let Claude read content but never change it?**
Yes. Write tools are the ones that change content, such as by sending email or editing files. Set each of them to **Blocked**, and do the same for any write tool added later.